A BDR team lead asks Claude which accounts opened deals after her team ran one outreach play. Before attributing anything, the roi-attribution skill in the partner-built Common Room plugin has Claude find out how many rep actions the question covers. The count matters because the skill's action-first domain match handles only about 150 actions.

The sizing call goes to `commonroom_query_analytics` with `metrics: ["actions"]` and no `groupBy`, carrying the filters that define the slice:

- `personaIds` or `memberIds`, to say which teams or reps.
- `segmentIds` when the question is about a play, since a play is a segment.
- `repMetrics`, for the kinds of action being counted.
- `repMetrics: ["recordsAddedToSep"]` together with `sepDestinations` when the count is limited to certain destinations, such as the `addTo…Sequence` ones.

For the team lead's play, Claude passes her team's ids and the play's segment id.